**Q: New to skills over MCP. How does an agent find out which skills a server has in the first place?**

SEP-2640, the Model Context Protocol (MCP) Skills Extension proposal created on 2026-04-23, defines two discovery mechanisms. The first is enumeration: the host calls the `skills/list` method, which every server declaring the extension implements. The second is optional: the server's instructions can point to a skill.

Both sit on top of a simpler baseline. A skill, meaning a directory of agent instructions with a `SKILL.md`, can be read directly through `resources/read` by anyone holding its URI, listed or not. A third method-level mechanism, `skills/get`, counts as retrieval and not discovery, because it needs a URI that you already have. The proposal is Final and kept as a historical record, and the current MCP specification is authoritative.